To tell a key problem from an availability problem on Claude Platform, retry with a fresh key. When an attempt to list Safety Cases fails with 401, 403, or 404, make sure no part of the key was left out, then create a new Console Admin API key and repeat the call. A 403 or 404 on that second attempt has a specific meaning: the organization does not have the beta Safety Cases API, part of the Compliance API, available to it.